**`CanUseTool` signature (TypeScript Agent SDK)**

`CanUseTool`, the TypeScript Agent SDK's type for a custom permission function, takes a tool name, the tool's input and an `options` object, and returns `Promise<PermissionResult | null>`. Three members of `options` are non-optional: `signal`, an `AbortSignal` signaled if the operation should be aborted; `toolUseID`, the unique identifier of this tool call within the assistant message; and `requestId`, which requires Claude Code v2.1.199 or later, as does returning `null`.

```typescript
type CanUseTool = (
  toolName: string,
  input: Record<string, unknown>,
  options: {
    signal: AbortSignal;
    toolUseID: string;
    requestId: string;
    // optional members omitted
  }
) => Promise<PermissionResult | null>;
```